**Q: When is it worth combining agents, skills and scripts in one slash command?**

The command-development skill of the plugin-dev plugin (anthropics/claude-plugins-official) lists four situations for such multi-component Claude Code slash commands: complex multi-step workflows, work that leverages multiple plugin capabilities, work that requires specialized analysis, and work that needs structured outputs. Its own example is a "Comprehensive review workflow" command with four phases. That command runs a lint script for static analysis, launches a code-reviewer agent for detailed analysis, uses a coding-standards skill for validation, and then compiles the findings into a report that follows a template.